When someone in a Claude Enterprise organization is blocked by the IP allowlist (beta) and needs an address added, an admin can't make the fix, because that role can't edit the list. The same holds for any other change to the allowed IP ranges in claude.ai. Take the request to a person who holds the owner or primary owner role.